**The Claude Console says our bucket is Active and I can see files under `slab/`. Does that prove everything is being stored?**

Those two signals prove less than that. For a customer-owned bucket in Enterprise Frontier Safeguards (EFS, in beta), **Active** means that at least one workspace is set to use the bucket. The status can show before any objects arrive, so don't treat it as evidence that storage works.

Files under `slab/` are better evidence, but only for one kind of data: they show that Sealed Safety Data arrives. They don't show that Transcripts or Safety Cases arrive, so the `slab/` listing can't confirm that part of your setup.